No operation for adding a user to one workspace, or removing a user from it, is currently available on Claude Platform on AWS. The Admin API is also incomplete there, with parts of it unavailable, and it is not the tool for managing who belongs to the organization. Both jobs move to the AWS side. Access to a workspace is granted or denied by policies written against that workspace's ARN, and organization membership is managed in the same service, AWS IAM.